**If I apply the Locked down profile, Claude Desktop on 3P talks to nothing except our inference endpoint, right?**

Not quite. The Locked down security profile for Claude Desktop on third-party (3P) targets air-gapped or maximally restricted environments, and the app's own traffic goes to a short list of places:

- your inference endpoint and your OTLP collector;
- `downloads.claude.ai`, for the VM bundle and the Claude CLI binary at session start, unless you deploy the offline installer;
- GitHub and a repository's `origin`, for Code sessions.

Claude's virtual machine also still checks for its own updates directly. Other paths remain on some devices, including Windows certificate revocation checks with DigiCert, Windows Error Reporting, and unsandboxed shell commands in Code sessions.